A real estate platform wants Claude to review a building's full photo set and inspection PDFs in one call. One property has 250 photos, and the developer has checked only that the tokens fit.

Tokens are just one of the limits. A single Claude API request can include up to 600 images or PDF pages. For models with a 200k-token context window, the cap is 100. The context window is the text Claude can reference when generating a response, and most Claude models have a 1M-token window.

The 250 photos are within the 600 cap but exceed the 100 cap, so on a 200k-token model she would have to split them across requests. Request size limits apply separately: with many images or large documents, a request might reach those limits before it reaches the token limit.